**Older seat-based Claude Enterprise plans and their seat names**

Some Claude Enterprise organizations were set up before Enterprise moved to usage-based billing, and they remain on a seat-based plan whose seats include a usage allowance. A customer negotiating a new Enterprise contract cannot obtain that arrangement and receives the single Enterprise seat instead. The legacy seats that these earlier organizations hold go by the names Standard and Premium.